`summarizeDocument()` is what the legal summarization function in Anthropic's examples is called in TypeScript, Go and Java. C# capitalizes it as `SummarizeDocument()`, PHP writes `$summarizeDocument()`, and Python uses `summarize_document()`. The function uses Claude to summarize a sublease agreement from two required inputs: the document's text as a string and a list of details to extract. It assembles a prompt out of those details, the summarizing instructions and the document. The Python call, which defaults to Claude Opus 5.6, looks like this:

```python
sublease_summary = summarize_document(document_text, details_to_extract)
print(sublease_summary)
```